**The evaluator and the handoff in anthropics/cwc-long-running-agents**

The GitHub repository anthropics/cwc-long-running-agents supplies example ingredients for a long-running agent harness. It is an unmaintained event demo. Two of its primitives deal with checking work and carrying it between sessions.

The fresh-context evaluator follows one principle: the builder, meaning the agent that writes the code, shouldn't grade its own work. After each feature, the user or a wrapper script invokes a separate subagent defined in `agents/evaluator.md`. It has no Write/Edit tools. From a context window that never saw the build, it reviews the diff and screenshots and returns `PASS` or `NEEDS_WORK` with specific findings. The call is:

```bash
claude --agent evaluator -p "<review prompt>"
```

After `NEEDS_WORK`, the findings become the starting prompt of the next builder session, closing the build/evaluate/rebuild loop. What the loop does with a verdict is left to the user.

The agent-maintained handoff addresses memory. A fresh session knows nothing of the previous one, and when a long session fills its context window, Claude Code summarizes the history and loses detail. The agent therefore scopes each session to one feature, writes a structured `PROGRESS.md` that it re-reads first on every restart, and commits at meaningful checkpoints so that `git log` is a second record. The `commit-on-stop.sh` hook is a backstop for work still uncommitted at session end.

The README calls the handoff the layer most sensitive to model capability. Its claim, which names no model version, is that newer models drift less and self-scope better, so it advises re-evaluating how much of `CLAUDE.md` is needed after each release.

A fourth core piece, a rubric for subjective work, is not shipped because it is project-specific.